**Leftover headers, parsers, and prefills in code bound for Claude Sonnet 5.6**

A client that still sends `context-1m-2025-08-07` or `interleaved-thinking-2025-05-14` is carrying beta headers that Claude Sonnet 5.6 doesn't need. Removing such headers is one of three steps reserved for migrations from Claude Sonnet 4, Claude Sonnet 4.5, and Claude Haiku 4.5. The other two are reviewing the code that parses tool input and replacing assistant prefills. A fourth step is narrower and leaves out Claude Sonnet 4: only Claude Haiku 4.5 and Claude Sonnet 4.5 are told to replace the `output_format` parameter.